**Worked Example: Planning a 30-Minute Live Talk with the pptx Skill**

Suppose a user asks Claude for a deck of findings to present in a 30-minute slot, with 6 minutes reserved for questions. The pptx skill in Anthropic's anthropics/skills repository guides the plan as follows.

**Slide count.** The skill sizes a live deck at about 1.5 to 2 minutes per slide, leaving time for questions if there will be any. Here 24 minutes remain for speaking, which gives 12 slides at 2 minutes each or 16 at 1.5 minutes each.

**Order.** Every slide gets one message, and the deck moves theme by theme. The pyramid, which the skill calls a common structure, opens with the main message, previews the sections in an executive summary, runs through the sections, and ends with a conclusion that usually includes next steps acting on the findings.

**Backgrounds.** Under the "sandwich" structure, the title and conclusion slides are dark and the content slides between them are light. The skill's other option is dark throughout, for a premium feel.

**Data slides.** A headline figure becomes a large stat callout, a big number at 60-72pt with a small label below. A before/after finding goes into comparison columns, which also suit pros/cons and side-by-side options. The next steps can appear as a timeline or process flow with numbered steps and arrows.

**Type sizes.** The text follows the skill's scale:

| Element | Size |
|---|---|
| Slide title | 36-44pt bold |
| Section header | 20-24pt bold |
| Body text | 14-16pt |
| Captions | 10-12pt muted |